A small team runs a homework helper on Claude Haiku 5.5 through the Messages API. Now and then a safety classifier stops an answer while it streams, and the response ends with `stop_reason` `"refusal"`. The lead developer would like the API itself to try the question again on a different model, so the app needs no retry logic.

That feature is server-side fallback, which retries a refused request on another model inside the API and adds the second model's events to the stream that is already open. It isn't available on Claude Haiku 5.5, so this app can't rely on it. The team can look at client-side fallback, which retries in the SDK but covers only some refusals in a stream on Claude Haiku 5.5. For the remaining refusals, the app replaces the partial text with its own message and removes the declined turn from the history.